**Okay, so we have a bunch of repos, and I'd love a heavier review on one of them and a lighter one on another. Where do I set how thorough Claude's Code Review is, and can it differ between repos?**

It can differ, because the review level is chosen for each repository. The setting lives in Code Review admin settings, where the Review level menu lists Quick, Standard (default) and Deep. Anthropic's Claude changelog says Owners are the ones who can make this choice, and it lists the feature for Team and Enterprise account types. In your case, an Owner could select Deep, the most thorough, slowest and costliest pass, for one repository and Quick, the lighter, fastest and cheapest pass, for the other.